"If nobody sees the reasoning, it should be over quicker." That was the theory behind a change to a stargazing planner on the Claude API, where users ask which objects to observe tonight. The developer set the `display` field on the thinking configuration, which controls what streams while the model thinks, to the option that streams nothing readable. He expected the thinking phase to shrink or vanish.

The thinking still runs in full under that option. What can improve is the moment when the final text that follows the thinking starts, which may come sooner. To see whether it does in his app, he measures time to first text and time to finish before and after, and runs his quality eval. Lowering effort or turning thinking off are different levers, classed as tradeoffs because they exchange capability for seconds.